"Three of the four are ready, so why not show them now?" asks Noor, who helps her uncle's furniture shop with its posts and is impatient to choose.

The gotchas file for the social-content-engine skill, in Anthropic's small-business plugin, warns against presenting a partial carousel, the side-by-side set of Canva designs offered to the owner. Its bad example looks like this:

```
Week 1 designs are ready:
[Option A — real preview]
[Option B — real preview]
[Option C — real preview]
[Option D — Show Image placeholder]
Which one should I use?
```

An owner who sees three real designs and one "Show Image" gray rectangle loses trust in the rest of the carousel, even though those designs are fine. The skill therefore has Claude fix the broken design and present the set only when all four have permanent, verified previews.